Standard data retention is what an organization's Claude workspaces have when the organization lacks Legacy ZDR, where ZDR means zero data retention. Accepting the Platform Zero Data Retention terms does not, by itself, change that setting. A company in this position that wants to offer ZDR to its end customers (its own customers) should ask its Anthropic account team about getting Legacy ZDR. That conversation comes before it separates eligible end customers' traffic from other traffic.